# How to turn the Anthropic git proxy off on Claude Code self-hosted runners

With the Anthropic git proxy, a runner in a Claude Code self-hosted environment (public beta on Team and Enterprise plans) has Anthropic serve git for its sessions. Follow these four steps when an environment's sessions use a git host other than github.com.

**1. Remove the setting.** Delete `--use-anthropic-git-proxy` from the runner's command. The environment variable `CLAUDE_RUNNER_USE_GIT_PROXY` also turns the proxy on, so take it out of any pod spec, Compose file or other place that sets it. In a shell:

```bash
unset CLAUDE_RUNNER_USE_GIT_PROXY
```

**2. Supply git credentials.** The runner now needs credentials that work without a prompt for each git host its sessions use, and github.com is no exception. Ship them in the image or use a `checkout` lifecycle hook. Don't count on anything that the runner user's global git config once held, since the runner deleted that config while the flag was set.

If you prefer to keep credentials in the global git config, order matters:

1. Stop the runners, because one started with the flag rewrites that config before every session.
2. Delete `$XDG_CONFIG_HOME/git`, which is `~/.config/git` by default.
3. Replace `~/.gitconfig`, or the file named by `GIT_CONFIG_GLOBAL`, with your own.

**3. Open the network path.** Let the runner reach each of those git hosts on port 443 or 22.

**4. Restart the runners.** They then register without the git proxy. Start each failed session again afterward.